HTTP 200 with a three-field JSON body is what success looks like when a Claude project is deleted through Anthropic's Compliance API. The shape, with placeholder IDs, is:

```json
{
  "id": "id",
  "claude_project_id": "claude_project_id",
  "type": "claude_project_deleted"
}
```

The deprecated `id` repeats `claude_project_id`, the deleted project's ID, while the optional `type` confirms the deletion. This response comes from the Delete project endpoint, `DELETE /v1/compliance/apps/projects/{project_id}`.